**Order of operations for a metric added mid-loop**

*Partway through hill-climbing my Claude app's eval I started measuring response length on the side, and it points to a different winner. I planned to recommend that variant today and tidy up the bookkeeping tomorrow. Fine?*

The recommendation comes last. When a newly computed metric changes which variant you'd pick, stop and work through these in order:

1. Add the metric to the runner's grader, so every result row carries it.
2. Declare it in `_state.json` under `metrics`.
3. Re-grade the existing variants in place, which makes the comparison like for like.
4. Rebuild the report and the status table.

With all four done, make the call. Until then the number exists only in your scratch script, where nobody else can verify it.